**My MCP App server says it's listening on port 3001. So where's my UI? I assumed starting the server would show it.**

Starting the server only makes the MCP endpoint available, by default at `http://localhost:3001/mcp`. The interface is rendered by an MCP host, the application that calls your tool, fetches the UI resource and displays it. That host has to support MCP Apps. You have several options:

- **Claude on the web** (claude.ai) or **Claude Desktop**. For local development, both need your server exposed to the internet, for example through a `cloudflared` tunnel, and added as a custom connector.
- **basic-host**, a test host for development included in the `modelcontextprotocol/ext-apps` repository. You point it at your server and open `http://localhost:8080`.

Keep your server running while you test with any of them.